With an AWS region in `AWS_REGION` and a Claude workspace ID in `ANTHROPIC_AWS_WORKSPACE_ID`, a Python script can call Claude Platform on AWS without passing any constructor arguments. Both values are required, since there is no default for either. After `pip install -U "anthropic[aws]"`, the script looks like this:

```python
from anthropic import AnthropicAWS

client = AnthropicAWS()  # region and workspace ID from the environment
client.messages.create(
    model="claude-opus-5-6",
    max_tokens=1024,
    messages=[{"role": "user", "content": "Name three AWS regions."}],
)
```

The class that picks up those environment values is `AnthropicAWS`.